**Handoff note: filing for Enterprise Frontier Safeguards from a cloud-hosted Claude organization**

To the administrator taking this over: we run Claude Models on Google Cloud (Anthropic managed) and want Enterprise Frontier Safeguards (EFS). We have one organization that serves customers and another for staff.

**Ask around first.** One application covers the whole company. If another group has submitted already, we don't submit again. The separate-filing rule is for government agencies, each of which applies on its own.

**Which organization files.** Ordinarily it is the one where EFS or the data retention exemption will be used. Because our customers are served from a separate organization, that organization files instead. For EFS in the staff organization, write to our account team. Please don't open the Verification Portal, Anthropic's program application site, from the staff side. Claude Platform on AWS follows the same rule.

**Your permissions.** You need `roles/claude.admin` on the Google Cloud project whose Claude organization applies, which is what lets you open the Console from Google Cloud. The counterpart on Claude Platform on AWS is the Admin role in the Claude Console, selected at sign-in from the AWS Console. On either platform you also need the Organization Admin role in every Claude organization that we have already linked in the portal.

**Other programs.** Give the account team or Anthropic support a list of the Anthropic access programs that our organizations use, because some can't be combined with EFS. The Cyber Verification Program can.

**For Legal.** EFS is in beta and is offered under our agreement with Anthropic, such as the Internal use only terms, the Commercial Terms of Service, and the Service Specific Terms.